A neuroscientist had a project folder full of imaging files and months of chats in the Claude Science desktop app. His institute holds its own encryption key with Anthropic, and he pictured the whole project sitting on Anthropic's servers under that key.

The picture is wrong. The app stores conversation history, files, artifacts, and memory on the member's computer, and Anthropic doesn't host them. Of that material, only what the app sends to Claude reaches Anthropic, for example the contents of a file that Claude reads during a conversation. There, in an organization with customer-managed encryption keys (CMEK), the organization's key covers it.

Access to the standalone app ended on December 16, 2026 (January 8, 2027 for Enterprise). His saved work isn't deleted, but it won't move automatically; he adds it to Claude at claude.ai/move-claude-science.